A craft brewery's developer has a label-copy agent on Claude Haiku 5.5 (`claude-haiku-5-5`) and plans to try Claude Opus 5.6 (`claude-opus-5-6`) for seasonal releases. She wants each job to stop at a set dollar amount and wonders whether switching models changes what she must enable.

The feature is session budgets in Claude Managed Agents: an optional hard spend ceiling set when a session is created. Its status is beta on every model, and requests need one beta header value:

```
managed-agents-2026-04-01
```

The same beta status and header hold on the Claude API, Claude Platform on AWS, and Claude Models on Google Cloud (Anthropic managed). A budgeted session does need models that have a public list price; otherwise creating it fails with a 400 error.